**Q: I administer a self-hosted environment for Claude Code cloud sessions. Is there a way to narrow the sessions list by status, ideally more than one status together?**

There is. The Claude Code 2.1.296 release on October 9, 2026 added a status filter for cloud sessions in admin settings. Go to the self-hosted environment's Activity tab, where the filter is available on both the Sessions list and the Runners list. It isn't restricted to a single choice: you can pick several statuses at once and view the matching sessions or runners together.